A session with Claude in Slack that has become stuck has a dedicated fix: `!restart`. The leading `!` marks it as one of a set of exact words, each of which triggers a fixed action instead of describing a task in free wording. In Claude Tag, the product that has Claude working inside a Slack workspace, these words are called commands.